Before launch, a landscape-design startup lists everything on its servers that calls Claude for a single nursery, after learning that `ANTHROPIC_API_KEY` is set on some of them. Each nursery has an OAuth access token from Linked billing (Claude Platform OAuth, in beta) that can bill only that nursery.

The callers fall into three groups:

- The `ant` CLI, and any SDK client that reads the token from `ANTHROPIC_AUTH_TOKEN`, send the key in place of the token.
- An SDK client given the token when it is built sends only the token.
- Other clients can send both, and the key wins, except on the Models endpoints, where the request can be refused.

When the key goes out, the Claude API authenticates the request with it, and the request is no longer limited to that nursery. The startup should unset `ANTHROPIC_API_KEY` wherever a nursery's token is used.